A legal operations specialist has been asked to prepare three write-ups of the same investigation for an attorney to check, and wants to know what to type for each reader.

In the Employment Counsel plugin from Anthropic's claude-for-legal repository on GitHub, the command is `/employment-legal:investigation-summary`. It takes two arguments: the matter name, then the audience. The audience is one of `hr`, `leadership` or `outside-counsel`, so the three requests look like this:

```
/employment-legal:investigation-summary [matter name] hr
```

```
/employment-legal:investigation-summary [matter name] leadership
```

```
/employment-legal:investigation-summary [matter name] outside-counsel
```

The specialist replaces `[matter name]` with the name of the matter. Each command drafts a summary of the privileged investigation memo suited to that audience, and each draft then goes to the attorney, who reviews, verifies and decides.